**Half the ingredient list on my recipe card is water-damaged. I wanted Claude to look up the gaps online, but I can't find the web search switch. Did I lose the feature?**

A missing switch can simply mean you have the new Claude experience, which has no web search toggle. There, Claude searches the web when it helps. Otherwise, enable Web Search and specify that you want Claude to search online.

For missing or damaged ingredients or steps, describe the problem and how to fill it: "The ingredient list is water-damaged. Search the web for traditional recipes and intelligently fill gaps based on what's visible and authentic preparation methods."